A contiguous block in which AI agents work and then produce a result someone can engage with is what made AI feel qualitatively different, in one healthcare executive's account. He said human interventions had become fewer over the previous eight to 12 weeks. Twelve to 24 months earlier, help had been narrow, saving time on physicians' notes or knowledge base searches without making room for truly new work in the day. The executive was Seth Hain, SVP of R&D at Epic, in his Q&A with Anthropic.